**How to attach an added key to a workspace**

*Okay, my key shows up under Encryption keys in the Claude Console. How do I make a particular workspace use it? We're on Claude Platform on AWS.*

Attaching a customer-managed encryption key (CMEK) takes three steps on the **Data retention** page of the Claude Console:

1. Choose the workspace in the dropdown menu at the top.
2. Pick the key under **Encryption key** and click **Save**.
3. Tick the checkbox confirming that you've read the CMEK documentation, and click **Confirm**.

Success shows as the message **Workspace settings updated.** The workspace must have no key attached yet, and it can't be the Default Workspace. Attaching is irreversible, so verify your selections before confirming.